# Where is that setting? A map of a Linked billing app's page in the Claude Console

An OAuth app for Linked billing (beta), the feature that lets customers pay for Claude usage through their own Claude organization, has its own page in the Claude Console. This map shows what lives where.

**Top of the page.** The **Client ID** can be copied here. It begins with `clid_` and is a public value. The app ties it to your redirect URI, the address in your product where the browser lands after approval, which has to follow the redirect URI rules.

**Setup warnings.** These appear if you created the app by clicking **Skip for now** twice, once in the client authentication dialog box and once on the **API authentication** screen. They point to the next thing to set up and stay until those settings are filled in.

**Appearance tab.** The homepage is stored when you click **Save changes**.

**Logo upload.** A logo saves at once. Supply a square PNG or JPEG, 256 to 2,048 pixels per side, 2 MB at most.

**Client authentication tab.** Under **Identity provider**, pick the issuer that signs your back end's tokens, such as AWS, Google Cloud, or Kubernetes. A missing issuer is added with **Register a new issuer**: fill it in and click **Register**. Any OpenID Connect provider qualifies as a federation issuer.

**Expected audience.** The same tab displays this value after you click **Save**. Your back end's client assertions, the short-lived JWTs that prove a request comes from your app, must carry exactly this value in `aud`. Keep them short-lived and within the issuer's maximum lifetime, which defaults to 1 hour, because an intercepted assertion works until it expires.